**Our customer passes Claude on to its own users. Does ZDR reach that far?**

*Chatty version: we sell to a software company that uses our Claude product internally and also serves Claude to its own customers. Is all of it covered?*

Only part of it can be. When an end customer (a customer of yours) serves Claude to their own customers, only the end customer's internal use can get zero data retention (ZDR). What they serve onward can't.

The internal use also depends on eligibility. On the models that your ZDR terms cover, you may offer ZDR only to eligible business customers, and not every end customer qualifies. Having a user profile for that company doesn't make it eligible, so the eligibility check still has to happen.